An accounting firm's agent keys invoices into an old desktop program and records each one through a custom `log_invoice` tool. Sample calls made the custom tool easier to specify, so the developer plans to attach samples to every tool in the request, including the screen-control one.

In the Claude API, those samples live in the `input_examples` field of a tool definition, and support depends on the kind of tool. The field works on user-defined tools and on Anthropic-defined client tools. It does not work on server tools, or on the computer use and browser use toolsets.

So `log_invoice`, being user-defined, keeps its examples. The computer use entry, through which Claude requests screenshots, clicks and typing that the application executes, gets none:

```json
{"type": "computer_toolset_20260801"}
```

Any server tool that the developer adds later is also declared without `input_examples`.